**Q: I'm working through the Building with the Claude API course and just finished the prompt methods in the example MCP client. How do I check that they work?**

Try them in the example client's command-line interface. Start it with:

```
uv run main.py
```

Once `list_prompts` and `get_prompt` are implemented, typing a forward slash shows the available MCP (Model Context Protocol) prompts as commands. Selecting one may ask you to choose from available options, such as document IDs. For example:

```
/format plan.md
```

This runs the server's "format" prompt, which rewrites the contents of a document in Markdown format, with `plan.md` as the chosen document. After you make the selection, the complete prompt gets sent to Claude.